**Q: I want a Claude Code hook that actually looks through my repo before deciding whether something is OK. Prompt hooks only seem to make one model call. Is there anything smarter?**

Yes, the agent-based hook, which you select with `type: "agent"`. Hooks are handlers that Claude Code runs automatically at specific lifecycle points. A prompt-based hook makes a single LLM call. An agent hook follows the same idea but adds multi-turn tool access: Claude Code spawns a subagent that can read files, search code, and inspect the codebase to verify the condition you described.

Keep in mind that agent hooks are experimental. Their behavior and configuration may change in future releases, so for production workflows you should prefer command hooks, which run a shell command.